**How do I get a list of all the External Storage my organization has set up through the Claude API?**

Send a `GET` request to `/v1/organizations/external_storage`. This is the List External Storage endpoint, part of the beta Claude API, and it returns your organization's External Storage with the newest entries first. All of its query parameters are optional, so the bare path works:

```bash
curl https://api.anthropic.com/v1/organizations/external_storage \
    -H 'anthropic-version: 2026-10-21' \
    -H 'anthropic-beta: efs-2026-10-01' \
    -H "Authorization: Bearer $ANTHROPIC_API_KEY"
```

Because of the newest-first order, the most recent External Storage appears at the start of the `data` array on the first page.